**Comparing Haiku, Sonnet and Opus settings in the math-olympiad skill**

The math-olympiad plugin in anthropics/claude-plugins-official configures its competition-math workflow differently for each model tier. The full details are in `references/model_tier_defaults.md`, and the summary is:

| Model | Solvers | Verify passes | Abstain after | Presentation |
| --- | --- | --- | --- | --- |
| Haiku | 8 | 3 | 2 revise fails | skip |
| Sonnet | 4 | 5 | 3 revise fails | yes |
| Opus | 3 | 5 + full pattern sweep | 4 revise fails | 2 drafts, pick cleaner |

The skill states the principle behind the table: weaker models get more parallel attempts and faster abstention, and stronger models get deeper verification and more presentation effort.

The abstention column concerns the point at which the skill gives up. Step 7 describes stopping after 3 failed revise cycles and returning "no confident solution," along with what was tried, what survived verification and where the proof breaks, without a guess.

The presentation column refers to step 8, which runs only once a proof has been shown correct. The skill's rationale is that a verified-correct proof is often not a beautiful one, and the order of discovery is rarely the best order of presentation. A fresh agent loads `references/presentation_prompts.md` and asks four things: what the simplest way to say it is, which lemmas should be inlined and which deserve to stand alone, whether anything is overkill (such as constructing a double exponential when linear suffices), and whether there is a 3-line hindsight proof. Haiku skips this pass, Sonnet runs it, and Opus writes 2 drafts and keeps the cleaner one.

The pass produces a LaTeX-formatted proof. A PDF follows through `scripts/compile_pdf.sh` on the condition that `pdflatex` is available, which is the case when `scripts/check_latex.sh` returns 0.